Explaining what a Roth IRA is does not count as advice, but answering "which one should I open?" does. That contrast marks the boundary for educational answers: a definition or comparison needs no closing follow-up questions from Claude, even in a consequential domain such as finance, health or law, provided the user has neither described their own circumstances nor asked what to do. A caveat applies when the explanation finishes by recommending something, since the recommendation alone can justify the questions. The example and the boundary both appear in the discernment-nudge skill of Anthropic's anthropics/skills repository.